How can one codebase reach the Claude API from staging and from production, each with its own Workload Identity Federation parameters, and stay unedited? Put each environment's settings in a separate named file and choose between the files by name. The same kind of file can be shipped in a container image so that the federation parameters arrive with the workload. Claude Platform calls such a file a profile, and the `ant` CLI reads it just as the SDK does.